The support macro at a veterinary appointment-notes company has one answer for every refused request: "Please reconnect your account." Clinics reconnect, and most keep getting a 403 with `user_profile_not_billable`.

The company uses linked billing, a beta feature of Claude Platform OAuth that lets an app bill a customer's Claude organization for Claude API requests. This error has four causes, to be checked in this order:

1. The request's credential is of a refused kind.
2. Operator-only authentication is turned off, so only the customer's own access token can bill them.
3. The customer's organization isn't eligible or has no billing set up.
4. Something is wrong that only Anthropic can see.

Linking the same organization again can fix only the second cause. The macro should therefore become a diagnosis: inspect the credential, check the authentication setting, ask how the clinic pays, and then escalate with a refused request's ID.